Tom, a student teacher, has five procedure steps, three short sorting categories, a glossary and a chart of misconceptions. He wonders how Claude decides what form each should take.

Anthropic's k12-lesson-differentiation skill tells Claude to pick blocks in `differentiation.json`, the file behind the teacher plan and tier worksheets, by what the content is, not how it should look.

His steps are a numbered sequence, so they become a `list` with `ordered: true`. The three categories suit `cards`, which hold 2–4 parallel items of roughly equal length and never long or unbalanced ones. The glossary's term/definition pairs go in a `table` without `headers`, while the misconceptions chart is real tabular data and takes a `table` with `headers`. Where students write, a `workspace` gives them space, sized `small`, `med` or `large`, or left at a grade-banded default.